A clear account of what changed and why accompanies the final step of proposing code to the Anthropic SDK for Rust. Before that point, the work sits on a branch cut from `main` in a fork of the repository and follows the code style guidelines. It includes new or revised tests where appropriate, plus documentation updates whenever public APIs or user-facing behavior are affected. The author also runs the test suite and verifies that every test passes. The SDK's contributing guide lays out this sequence under "Submitting pull requests".